**For Claude models that need 30-day retention, where does the data go if we configure nothing?**

It goes to Anthropic-managed storage, which is storage that Anthropic runs. In the Claude Console, workspaces using it are on the card labeled **Anthropic managed**, and that card is the default for the Claude models that require 30-day data retention.

One consequence is worth knowing if you're evaluating Enterprise Frontier Safeguards (EFS, in beta). A workspace on Anthropic-managed storage isn't on EFS, because Anthropic stores encrypted copies of its prompts and responses. EFS instead requires a bucket in your own cloud account.